The demo of a vintage-clothing shop's product-description writer is set for Friday afternoon, and on Thursday evening the developer wants a key for Claude that will still work then. Her tool can't sign AWS requests, so she needs to know how long each kind of key lives.

Claude in Amazon Bedrock accepts bearer tokens, called Amazon Bedrock API keys by AWS, in two types. A short-term token lasts up to 12 hours, and it ends sooner if the AWS session that generated it ends first. One made Thursday evening would be gone before the demo, so she should generate it on Friday.

A long-term token remains valid until its expiration date, and one created without an expiration date never expires. AWS recommends the long-term type only for exploration.